To study the STDIO and StreamableHTTP transports of the Model Context Protocol (MCP), a learner on Claude Academy can follow a run of five lessons. "JSON message types" comes first, then "The STDIO transport". Three lessons on StreamableHTTP follow: "The StreamableHTTP transport", "StreamableHTTP in depth", and "State and the StreamableHTTP transport". These five make up the section called "Transports and communication" in the course "Model Context Protocol: Advanced Topics".